How many certificate authorities can one tunnel trust at the same time? An operations lead asks this while planning a rotation of his company's CA (certificate authority) certificate, hoping to overlap the old one and the new one.

In the Anthropic Terraform provider, each `anthropic_beta_tunnel_certificate` resource is a CA certificate attached to a tunnel, and a tunnel holds at most two certificates that are not archived. The limit of two exists so that one certificate can replace the other without a gap. His plan fits: register the new certificate while the old one is still in the trusted set, then archive the old one. A third non-archived certificate would exceed the limit. The limit counts only certificates that are not archived, and the read-only `archived_at` attribute is null for a certificate that is still trusted.